Front-end developer Oskar builds pages from design images, then squints at two windows side by side to spot spacing and color mismatches. He wants the comparison done for him.

Claude Code can be asked to check its own result against the design. Following the Claude Code prompt library, Oskar first pastes, drags, or @-mentions the design image, then sends:

```text
implement this design, then take a screenshot of the result, compare it to the original, and fix any differences
```

This prompt needs a way for Claude to render the result and take a screenshot of it, and the setup depends on where Claude Code is running. The Desktop app has that ability built in. Oskar works in the terminal, so he has to install either the Chrome extension or a Playwright MCP server before the prompt can do the screenshot step.